A legal recruiter keeps hearing similar complaints from the hiring partners he works with. Their teams feel stretched, open roles stay open, and clients want answers sooner. He wonders whether anyone has described these pressures together, so that he can frame the conversation with his own clients.

One such description appears in "Claude for the legal industry", a guide from Anthropic. It says that the legal profession "is at an inflection point" and that the work is getting more demanding. The guide gives three reasons: matters are more complex, clients expect faster turnaround, and hiring is harder than it used to be. The recruiter's own concern, hiring, is therefore one of three pressures in Anthropic's account, alongside the difficulty of the matters and the speed that clients want. If he repeats this framing, he should attribute it to Anthropic, since it is the company's own assessment of the profession.